# Troubleshooting: a user reaches an unlisted Claude for Government tenant

**Symptom.** Your proxy is supposed to enforce a tenant restriction, the allowlist that limits which Claude for Government tenants your network can reach. A user still gets into a tenant that is not on the list.

**Background.** Claude for Government refuses a request when the `Anthropic-Allowed-Tenant-Ids` header is present and the authenticated user's tenant is not in it. A request without the header is treated as unrestricted. Look for places where the header goes missing or where a client can influence it.

**Cause 1: the request bypassed the appliance.** A device that is off your network never passes through the proxy, so its requests carry no header. Confirm that your controls for routing managed devices through the appliance are in force.

**Cause 2: the host is outside the rule.** The rule needs to match the Claude for Government domains provided at onboarding. If your agency has its own custom domain, that domain must be included too.

**Cause 3: TLS inspection is off for the host.** The service runs over HTTPS, and the appliance can only add the header to the encrypted request when it inspects TLS for these hosts.

**Cause 4: the rule appends.** With an "append" or "add" action, a client that supplies its own header value can deliver both values to the server. The outcome is a bypass or failed requests for that client, depending on how the appliance merges them. Everyday traffic looks healthy, which hides the fault. Switch to the gateway's "set" or "overwrite" action.